Priya, a product designer, has cloned anthropics/claude-agent-sdk-demos from GitHub and wants to see the sample chat interface in her browser before a meeting. She is unsure which commands to type and which address to open.

Three commands run the Simple Chat App demo:

```bash
cd simple-chatapp
npm install
npm run dev
```

The final command starts two processes together: the backend server on http://localhost:3001 and the Vite dev server, which handles the React frontend, on http://localhost:5173. Priya needs no second command for the other half of the app.

The address to visit is http://localhost:5173, the frontend, and not the backend's port 3001. The demo's README lists two prerequisites: Node.js 18+ and Claude Agent SDK credentials, supplied by setting the `ANTHROPIC_API_KEY` environment variable.